An escape-room booking service wants its internal tooling to print a useful hint whenever Anthropic answers "not found" while the team manages its alert addresses. The developer needs the full list of reasons.

Those addresses are organization webhook endpoints: URLs where Anthropic sends events about your organization. The feature is in beta on the Claude API, under `/v1/organizations/webhooks`. A `404` from it has five possible causes:

1. The request lacks the `anthropic-beta: webhooks-2026-10-07` header.
2. Anthropic hasn't turned on organization webhooks for the organization.
3. The organization has HIPAA readiness enabled, which rules the feature out.
4. The credential is of a kind these requests don't accept.
5. The `webhook_endpoint_id` matches none of the organization's endpoints.

The hint should list all five. The fifth applies only to requests that carry an ID, such as `GET /v1/organizations/webhooks/{webhook_endpoint_id}`, so the tool can skip it for list and create calls.